**Q: Can't we just ship the agent and bolt on tracing later if something breaks?**

Anthropic advises against that in "Building AI agents for startups" (November 2025). Under the recommendation to make agent decisions visible, the article says it is best to build observability, meaning the ability to see how an agent arrived at its decisions, into your systems from day one. When something goes wrong or a decision seems off, you need to trace exactly how the agent reached that conclusion. Adding this afterward is the hard route: the article states that retrofitting observability into complex agents is painful. The advice is aimed at startups moving from early wins to larger agent challenges.